Claude in Amazon Bedrock emits logs to two AWS services, CloudWatch and CloudTrail. Anthropic's recommendation is to retain activity logs on at least a 30-day rolling basis, which helps with understanding usage patterns and investigating potential issues. Data handling for the service is governed by Amazon Bedrock, and the details are in the AWS documentation titled Data protection in Amazon Bedrock.